Access tokens from the `ant` CLI's `ant auth login` can expire, which matters to a script that sends one to the Claude API with `curl`. The refresh is built into the step that fetches the token: if the active profile's token is already expired or close to expiring, it is refreshed first and printed afterward. That behavior belongs to the command `ant auth print-credentials --access-token`.